In the Messages API, a `web_search` entry in the request's `tools` array turns on Claude's web search tool. The tool's settings, including `max_uses`, domain lists and `user_location`, are written on that same entry. This Python fragment shows one such setting:

```python
tools=[{"type": "web_search_20250305", "name": "web_search", "max_uses": 5}]
```

Claude Managed Agents works differently. There, web search is part of the agent toolset and on by default, and it comes without `max_uses`, `citations` or `cache_control`.